A Python developer has a release-management agent built on Claude with dozens of tools. One of them opens GitHub issues and is rarely used, so she wants Claude to read its definition only when it is needed.

Tool search does this, and turning it on takes two changes. First, she adds one more entry to the tools list: `tool_search_tool_bm25_20251119`, the tool that Anthropic provides and that Claude uses to look up her other tools. Second, she adds `"defer_loading": True` to the definition of each tool that Claude should look up:

```python
tools = [
    {"type": "tool_search_tool_bm25_20251119", "name": "tool_search_tool_bm25"},
    {
        "name": "create_github_issue",
        "description": "Open an issue in a GitHub repository",
        "input_schema": {
            "type": "object",
            "properties": {"title": {"type": "string"}},
        },
        "defer_loading": True,
    },
]
```

Because a lookup costs a little speed, she leaves `defer_loading` off the tools that Claude uses in almost every request.